How is a tool's output matched to the right request in a Claude Managed Agents (beta) session? The match is by event ID, not by tool name. The client copies `id` from the `agent.custom_tool_use` event into the answer's `custom_tool_use_id`, wraps the output text in a `content` list, and posts the whole thing as a `user.custom_tool_result`. In TypeScript, `event` is the call and `result` is the text your tool produced:

```typescript
await client.beta.sessions.events.send(session.id, {
  events: [{
    type: "user.custom_tool_result",
    custom_tool_use_id: event.id,
    content: [{ type: "text", text: result }],
  }],
});
```